To get an agent on Claude Managed Agents (beta) to load a particular page that nothing in the session has mentioned, put the URL in the text of a user message. Several seemingly reasonable alternatives fail: the system prompt, an attached file, an MCP tool's result, output of `bash` or another sandbox tool, and anything Claude writes itself. Agent configuration fails as well, even when the site is on the `allowed_domains` list. None of these places lets `web_fetch` open the address.